**Reading the reason out of a failed SDK call**

A refusal from the Admin API during Enterprise Frontier Safeguards (EFS, beta) storage setup makes the SDK call fail with an error. In a Java, PHP or Ruby program, for instance, printing that error shows the complete response body, and the reason can be found there under `error.details.error_code`, with values such as `organization_not_eligible`. Searching the error text won't work in a Rust program, where the body is absent from it. Rust code gets the value by calling `error_code()` on the API error.